**Comparison: approvals tools and planning tools in the Adobe Workfront plugin for Claude**

The Adobe Workfront plugin, listed in the Claude marketplace on claude.com, names 24 tools in two groups of unequal size. The prefix of a tool's name shows its group.

| | `approvals_` group | `planning_` group |
|---|---|---|
| Number of tools | 20 | 4 |
| Subjects in the names | documents, approval workflows, reminders, templates, users, teams, projects, region | workspaces |
| Names containing "template" | 5 | 1 |

Templates show the difference most clearly. On the approvals side, four tools handle the templates themselves: `approvals_list_templates` lists them, `approvals_search_template_by_name` searches for one by name, `approvals_create_template` creates one and `approvals_update_template` updates one. A fifth tool, `approvals_create_approval_from_template`, belongs with the approval workflow tools, since what it creates is an approval.

On the planning side, the word appears only in `planning_create_workspace_from_template`. The remaining planning tools are `planning_create_workspace`, `planning_get_workspace` and `planning_get_workspace_list`.

The verbs in the names differ as well. Planning tool names use only "get" and "create". Approvals tool names use a wider set that includes "find", "get", "resolve", "create", "update", "delete", "send", "list" and "search". The single name with "delete" among all 24 is `approvals_delete_approval_stage`, another of the approval workflow tools.